**`max_tokens` of `1` after a prefill is removed**

`max_tokens` set to `1` ends a Claude Messages API response after one token. That worked for a one-letter answer on Claude Opus 4.5 because a prefill, the final `assistant` text `The answer is (`, made the letter come first. On a model that doesn't accept a prefill, the value has to be high enough for the whole response. Where thinking is always on (such as Claude Opus 5.6) or on by default (such as Claude Haiku 5.5), thinking tokens count toward `max_tokens` as well.